**My Zoom App calls `connect()` from the in-meeting side. That should be enough for the main client side to get messages too, right?**

No, a call on one side is not enough. A Zoom App can run a main client instance (`inMainClient`) and a meeting instance (`inMeeting`) at once, and for them to exchange messages each one has to call `connect()` on its own. The app communication example in the Zoom plugin's zoom-apps-sdk skill, part of Anthropic's knowledge-work-plugins repository, lists this among its important notes. Run this line in the main client code and again in the meeting code, after `zoomSdk.config()`:

```javascript
await zoomSdk.connect();
```